**Where asset-comps accumulates its research**

Research gathered by the asset-comps skill (anthropics/life-sciences on GitHub) is dated with a single YYYY-MM-DD day, or with the first and last day when enumeration and research ran over several. The drug under analysis and its rivals are described in matching formats:

```json
"efficacy": ["[entries in the same shape as a competitor's efficacy]"],
"safety": "[an object in the same shape as a competitor's safety]"
```

These records sit under `researched_on`, `subject_asset`, `landscape`, `competitors`, `coverage` and `anomaly_flags` in the file that the research phase writes and updates, `findings.json`.